To know whether a Claude Managed Agents turn was interrupted or completed naturally, a client has to remember that it sent `user.interrupt`, for example with a local flag that its event-draining loop checks. The stop reason will not reveal it, since the platform has no value reserved for interruptions. Both kinds of turn report `stop_reason: end_turn`.